**Q: My local MCP server is in TypeScript. What do I run to turn it into a file people can install?**

The format you want is MCPB, a local MCP server packaged with its runtime as one installable file. The build-mcpb skill, part of the mcp-server-dev plugin in the anthropics/claude-plugins-official GitHub repository, gives a three-step Node pipeline:

```bash
npm install
npx esbuild src/index.ts --bundle --platform=node --outfile=server/index.js
npx @anthropic-ai/mcpb pack
```

The first command installs dependencies, the second bundles `src/index.ts` into `server/index.js` with esbuild, and the third produces the bundle. If native dependencies resist bundling, the skill's alternative is to copy `node_modules` wholesale and then pack as usual.